**How long does Anthropic keep my exported traces in my observability tool, and who decides who can read them there?**

Anthropic doesn't control either one. After Claude Platform delivers OpenTelemetry spans to a destination (the OTLP endpoint that you configured), the data is held by the service that you picked, outside Anthropic. That service's retention rules determine how long it stays, and its access controls determine who sees it, so review those settings with your provider.

There are two paths to keep apart. Spans that the Claude API emits are sent by Anthropic to your destination. Spans from SDK tracing, which describe your client, go directly from your own environment to your exporter.